Hana is a junior developer at a game studio, writing her first configuration for the Anthropic Terraform provider. She knows she has to say "on" or "off" for the organization's Compliance API, but she is unsure what form the value takes. Is it a word, or a yes-or-no flag?

It is a nested object. In the `anthropic_compliance_settings` resource, the `state` argument has two optional nested attributes, `enabled` and `disabled`. Neither attribute has any fields of its own, so there is nothing to put inside the braces, and each one is written as an empty object.

To turn the Compliance API on, Hana writes:

```terraform
state = { enabled = {} }
```

To turn it off, she would write:

```terraform
state = { disabled = {} }
```

The attribute's name carries the choice. The `disabled` form stops activity recording, and events missed while it is off can't be recovered.